**I'm nervous about cluttering our workspace. Does the Common Room prospect skill save companies automatically once it finds a match?**

It does not. The prospect skill in the Common Room plugin states that nothing is saved or segmented without the seller's approval, and it tells Claude to show what will be written first: the records, the fields and the segment.

When the seller asks to save, the sequence has five parts. Claude dedupes by checking each net-new company by domain with `commonroom_list_objects`. It checks fit against the seller's criteria and the ICP (who the seller's company sells to) and recommends save or skip. It saves the approved records, then handles the segment. Finally it reports what was saved, already existed, was added to the segment, was skipped or failed.